**Still capped at 20 strict tools per request on Claude Opus 5.6?**

No, that cap belongs to Claude 5.5 and earlier models. On Claude Opus 5.6, a single request can carry 256 strict tools, meaning tools declared with `strict: true`. The schema complexity limits that restricted optional parameters and union-type parameters on those older models don't apply to Claude Opus 5.6 either.

The relaxation covers complexity limits only. The remaining JSON Schema limitations for structured outputs and strict tool use are still in force. For example, every object in a strict tool's `input_schema` must set `additionalProperties: false`.